**Where does the API-calling code run in a desktop agent?**

It runs outside the desktop that Claude operates. That desktop belongs in a minimal-privilege VM or container dedicated to a single session, stripped of credentials and host mounts, and carrying just the applications required for the job. A task that needs only a calculator gets only a calculator. Set this up before pointing your driver, the code that operates the desktop, at any machine that isn't disposable. This is the isolation step for the beta computer toolset in the Claude Python and TypeScript SDKs.